Getting up to speed on code bases and building long-running agents are tasks for which Thomson Reuters employees turn to Claude Code, as Anthropic reported in July 2026. A different set of needs, process automation and light prototyping, arises among the company's product, operations and business teams. For that work, those teams rely on Claude Cowork.